The binder-gauntlet skill (Anthropic's anthropics/life-sciences repository) tells Claude to run cheap checks on the binder shortlist at every selection or refinement round, to decide what to keep, drop, mutate or redesign. They are sequence liabilities (above all labile motifs inside the interface), A280 measurability, pI and charge patches, hydrophobic patch on the free face, low-complexity or poly-residue runs, a self-association co-fold and designability/sequence recovery. The current top N also get out-of-objective re-prediction with pose agreement, a monomer refold and the partner-superposition blocker test. The skill reasons that a liability costs nothing at round one but a redesign or caveat in a final candidate.